**Handoff memo: the webhook service behind our ticket-escalation agent**

You are inheriting a Python service that supports a Claude Managed Agents scheduled deployment (beta, `managed-agents-2026-04-01`). The agent calls MCP tools on a cron schedule, and this service is the only thing listening.

**Run events.** A deployment run is the record of one trigger attempt. When a `deployment_run.*` event arrives, we read `data.deployment_run_id` and pass it here:

```python
def inspect(run_id):
    run = client.beta.deployment_runs.retrieve(run_id)
    if run.session_id:
        print("follow session", run.session_id)
    else:
        print(run.created_at, run.error.type, run.error.message)
```

In the first branch, nothing about the session is special because a schedule created it. Watch it through the event stream or webhooks as you would any Managed Agents session.

The second branch handles rejected triggers. If someone archives the environment, for example, the record has `"type": "deployment_run"`, a null `session_id`, and an `error` of type `environment_archived_error` whose message states that the environment is archived. The record's `id`, `deployment_id`, `created_at`, `trigger_context` and `agent` (ID plus version) are still filled in, so include them in the alert.

**Approvals.** Please do not remove the `session.status_idled` handler. No client is attached when a schedule fires, and MCP tools default to `always_ask`, which pauses the call for approval. A call under `auto` with no determination pauses too. Without an answer from our handler, the run waits indefinitely.

**Async tools.** Our deployment sets `async_tools` to `{type: "enabled"}`. In that mode the idle webhook might not fire for a call awaiting approval, so a second job lists the events of sessions in `running` state to catch pending calls.